**`plugin_id` validation in the Plugins API**

`plugin_id` identifies a plugin in Claude Enterprise Plugins API paths such as the following:

```
GET /v1/organizations/plugins/{plugin_id}
```

The value must begin with `plugin_`, as in `plugin_01Hq3vX8kZcN2mB7pR4tY9wL`. If the prefix is missing, the API returns `400`. If the prefix is present but the ID is not in your organization's plugin inventory, the API returns `404`.